The string `claude-haiku-5-5` serves as the Claude Haiku 5.5 ID on four cloud offerings, and the Claude Haiku 4.5 ID that it replaces varies among them. Claude Models on Google Cloud comes in an Anthropic managed form and a Google managed form, each with its own older ID.

```text
Claude Platform on AWS:             claude-haiku-4-5           -> claude-haiku-5-5
Microsoft Foundry:                  claude-haiku-4-5           -> claude-haiku-5-5
Google Cloud (Anthropic managed):   claude-haiku-4-5-20251001  -> claude-haiku-5-5
Google Cloud (Google managed):      claude-haiku-4-5@20251001  -> claude-haiku-5-5
```

Amazon Bedrock is a separate case and uses different IDs.